**Ending standing approvals only for tools not marked read-only**

An administrator may want standing approvals in the Claude tab to stop for MCP tools whose server hasn't marked them read-only, while approval for the rest of a task remains possible. The control has limits. Auto mode gains no prompt, since the safety classifier keeps deciding. Runs of scheduled tasks and tools set to `"allow"` in `toolPolicy` are unaffected, and so are local Code sessions, apart from the built-in Microsoft 365 connector's write tools in 20.12914.0 or later. In Claude Desktop on 3P 19.9903.0 or later, this is `mcpWriteToolsAlwaysAllowEnabled` with the value `false`.